**Q: I've read through the hook-development skill in plugin-dev and want to go further. Where does it send people for official docs, or for hooks in an actual plugin?**

A: For documentation, the hook-development skill in Anthropic's plugin-dev toolkit links to the official Claude Code hooks page at https://docs.claude.com/en/docs/claude-code/hooks. For examples beyond its own, it names the security-guidance plugin in the marketplace as the place to look. Hooks are the event-driven automation scripts that run in response to Claude Code events such as PreToolUse or Stop. The skill lists both pointers among its external resources, alongside its advice to use `claude --debug` for detailed logs and `jq` for validating hook JSON output.